A pain specialist whose main outcome is reported by patients is deciding whether participants should know which treatment they receive, and how long the study should last. Anthropic's clinical-trial-protocol skill, in the anthropics/healthcare repository, covers both questions in subsection 4.2 of the protocol, Scientific Rationale for Study Design.

On blinding, which means concealing treatment assignment, the skill has Claude explain why the approach was chosen. Blinding minimizes bias for subjective endpoints, while open-label (unblinded) can be acceptable for objective endpoints. A patient-reported pain outcome is subjective, so the skill's reasoning points toward blinding in this study. On duration, Claude bases the rationale on the expected time to effect, the natural history of the disease and similar trials. The blinding level and durations themselves are stated earlier, in subsection 4.1, Overall Design.